**Is memory on self-hosted sandboxes GA for any model?**

*Quick check before I plan a rollout: I figured memory stores in self-hosted sandboxes were generally available, at least on newer models like `claude-opus-5-6`. Do I still need a special header?*

It isn't generally available on any model. Memory stores in self-hosted sandboxes, where your own worker process downloads stores into the sandbox and syncs the agent's changes back, are in beta on every model, `claude-opus-5-6` included.

You reach the feature through Claude Managed Agents on the Claude API, and a beta header is required:

```
managed-agents-2026-04-01
```

Beta headers give access to experimental features and new model capabilities before those become part of the standard API. Picking a different model won't remove the requirement.